If a cloud session lost its slot partway through a turn such as `/code-review` on a Claude Code self-hosted runner (public beta, Team and Enterprise plans), check the installed version. Two things need to be at v2.1.309 or later: the runner and the child binary. The cause was the startup timeout handling in v2.1.299 through v2.1.308, where a session was released, mid-turn or not, whenever the timeout ran out with no `user` or `assistant` message seen. That timeout is the one set by `--startup-timeout-min`.